What should go in the database after Zoom hands back fresh credentials? Mei, designing tables for a webinar analytics dashboard, needs to know which fields arrive and how to record when they run out. According to the partner-built Zoom plugin's token-lifecycle guide, a refresh response holds three values: a new `access_token`, a new `refresh_token`, and `expires_in`, which is 3600 seconds, or 1 hour. Because `expires_in` counts seconds while `Date.now()` counts milliseconds, the guide's middleware example multiplies by 1000 and adds the current time to get an absolute expiry:

```javascript
const now = Date.now();
const { access_token: new_access_token, refresh_token: new_refresh_token, expires_in } = response.data;

await updateUserTokens(userId, {
  access_token: new_access_token,
  refresh_token: new_refresh_token,
  token_expiry: now + (expires_in * 1000)
});
```

Mei's table therefore needs both tokens and a `token_expiry` value for each user.